**Q: A colleague told me Claude Managed Agents falls outside Zero Data Retention and HIPAA. Is that true?**

Your colleague is right. According to `cma-primitives.md`, the inventory in the anthropics/launch-your-agent repository that was refreshed against the live docs on 2026-09-21, Claude Managed Agents is not eligible for Zero Data Retention (ZDR) or for a HIPAA BAA. The reason given is that the product is stateful by design. It is built for long-running, asynchronous, stateful work, and each session, meaning one running agent instance, holds its conversation history and sandbox state. You can delete sessions and files at any time, but the product remains ineligible for both ZDR and HIPAA coverage.